**How do decisions get made inside the MCP Infrastructure WG? Do the leads just decide everything?**

The Leads decide some things autonomously, but authority in the Model Context Protocol (MCP) Infrastructure Working Group depends on the type of decision. Meeting logistics and scheduling are up to the Leads, and so are the group's priorities. The design of infrastructure and automation within the group's scope requires Infrastructure WG consensus. Routine maintenance of infrastructure that the group owns is decided by infrastructure maintainers, who act within agreed policy. These rights cover decisions about the group's own work, and changing another team's infrastructure takes agreement with its responsible owners.